Knowing that a clause should be rewritten is more useful when the reason comes with it. When Claude reviews an agreement, it can deliver both in a single file: the proposed edits show up as tracked changes, and margin comments say why each one is worth making. An edit that removes an auto-renewal clause, for example, would carry a note about the lock-in it avoids. This deliverable is the redlined contract.